**Sends with neither a prompt nor a check**

Calls to the send and calendar tools of Claude Desktop's local Microsoft 365 connector can end up entirely unreviewed after an administrator marks them `allow` in `toolPolicy`. One route is a mod: its own calls to an allowed tool skip both the user prompt and the safety classifier, even in Auto mode. Another is that tasks have no Auto mode to offer, which leaves the classifier out of the picture. Tasks get that mode only when `autoModeEnabled` is set to `true`.